Nothing errored when a sports-news site switched its match-recap generator from `claude-opus-5-5` to `claude-fable-5-2`, yet latency, cost and the recaps themselves shifted. The developer never told either model how hard to think.

Part of the explanation is the `effort` parameter, which controls how deeply the model thinks. Claude Opus 5.5 defaults to `medium`, and Claude Fable 5.2 defaults to `high`. A migrated request that omits `effort` runs one level higher. It succeeds, so the change shows up only as different cost, latency and results. The fix is to set `effort` explicitly in each request (it's `output_config.effort` in the Messages API) so that the level is a choice. After that, re-run the effort sweep, meaning a comparison of effort levels on the site's own evals, and re-baseline cost and latency on Claude Fable 5.2.